A team that runs Claude through Google Cloud under Anthropic's management can still look up its configured rate limits from code. Requests go to that platform's base URL and authenticate with that platform's credentials, which take the place of `https://api.anthropic.com` and an Admin API key. The offering is named Claude Models on Google Cloud (Anthropic managed), and the endpoints callable this way are the Rate Limits API endpoints that read limits.